Sales at Hana's garden-supply shop are up, and she is ready to call it a strong season. Her business partner asks whether everything is selling better or only one item.

The growth-pulse skill in Anthropic's small-business plugin (anthropics/knowledge-work-plugins) has a rule for this: Claude should always check whether a revenue trend survives removing the top mover, the product contributing most to the change. A headline such as "Revenue up 12%" reads as broad health. If one product, or SKU, accounts for all of it while the others are flat or down, the business is more fragile than the headline suggests. The skill's gotchas file rejects "Revenue up 12%. Growth engine is healthy." and offers this instead:

```
Revenue up 12%, but entirely from one product — the summer bundle, up USD 9,800.
Every other product is flat or down. The headline is real; the breadth isn't.
```